On Microsoft Foundry (hosted on Azure), the browser use tool's model list is four entries shorter than the list on Claude Platform on AWS. The tool lets Claude navigate and act on webpages in a browser that your application runs, and both platforms offer it through the Messages API. The models that Azure-hosted Foundry lacks are Claude Fable 5.2, Claude Fable 5.1, Claude Fable 5, and Claude Opus 5.6.